In anthropics/claude-code-playground, a GitHub repository, the `claude-code/claude-md/` directory pairs each `CLAUDE.md` file with commentary. That commentary covers three things: what the project is, which instructions earn their place in the file, and which instructions were removed along with the reasons for removing them. The files themselves are real ones that people on the team use.